Giving Claude more context and more tools lets a business development team get more done, in the view of one rep on Anthropic's business development team. That belief supports his recommendation that teams new to Claude simply begin experimenting, which he ranks as his best piece of advice. The rep is John Albert, who wrote in August 2026 about how his team uses Claude for inbound and outbound work.